**Q: New to this. How do I get Claude to do something recurring in our Slack channel with the On-Call Kit, like keep an eye on an alerts channel?**

You create a routine. In Anthropic's On-Call Kit, a routine is a standing task Claude runs in the Slack channel on a schedule or trigger, such as "watch #ci-alerts" or "post the handoff Monday 9am". To create one, paste or say the request in the channel. Anyone in the channel can list routines or disable them.

The kit lists the channel's routines in a canvas, which is Slack's built-in document attached to a channel. That canvas can optionally also hold the weather report, the kit's opt-in standing status report.